Retention, use for training and subprocessor handling are not guaranteed the same way across Claude account types: Team, Enterprise, Work, Education and individual accounts differ, as Anthropic's `legal-clinic` plugin puts it. For a law school clinic, that means establishing its tier and reading what the relevant terms say about client data before students use the plugin on real matters. The `cold-start-interview` skill, in the anthropics/claude-for-legal repository, makes this confirmation one of its four ethical preconditions and has the result written into the plugin config.